Thirty-day data retention is a requirement for some models on Claude Platform, and it affects the storage setting in one particular workspace. That workspace is the one with Enterprise Frontier Safeguards (EFS) off, which a company offering EFS keeps for ineligible customers. Using such a model there calls for Anthropic-run storage, and the Claude Console presents that option as a card labeled **Anthropic managed**.